Switching away from a product can stop being a product decision and become a full-scale operational project. That happens once customers have used it in daily operations long enough to build automations on it, teach staff to use it, wire it to data sources and other tools, and shape their prompts, workflows and standardized outputs around its behavior. Anthropic's Founder's Playbook, a guide to building an AI-native startup, calls this effect workflow lock-in and says it strengthens with continued use.